**Q: Claude gets a 502 "injection failed" on every S3 upload, yet CloudTrail shows `AssumeRoleWithWebIdentity` succeeding. Is AWS rejecting the upload?**

AWS never saw it. In Claude Tag's federated agent access, HTTP 502 with a reason beginning `injection failed ("<connection name>")` after a successful `AssumeRoleWithWebIdentity` event means that the sign-in worked, but Agent Proxy couldn't sign the request with the role's credentials, so the request never left for AWS. CloudTrail may also show no new event, because Claude was reusing credentials from an earlier sign-in. The failure repeats for one kind of request, such as every call to one host or every S3 upload, while other kinds may still work. The connection name can be missing, for example where Claude has channel-only access. The rest of the reason names the cause.